**Annotated shell session: gathering issuer values for Claude Platform**

An engineer is preparing to register a kubeadm cluster as a federation issuer for Workload Identity Federation (WIF), so that its pods can authenticate to the Claude API with service account tokens. She starts with the cluster's OIDC discovery document.

```bash
kubectl get --raw /.well-known/openid-configuration | jq -r .issuer
```

The command prints `https://kubernetes.default.svc.cluster.local`, the typical kubeadm value. WIF requires `--service-account-issuer` to be configured on the API server, and most distributions set the flag by default. A platform team can confirm the value for someone without access to the API server configuration.

Her next question is how Anthropic will obtain the JWKS, the key set used to validate token signatures. A publicly reachable issuer should use `"jwks": {"type": "discovery"}`, and going without inline keys requires a JWKS endpoint that answers from the public internet over HTTPS on port 443. Her issuer is not public, so she takes the other route and fetches the keys from inside the cluster.

```bash
kubectl get --raw /openid/v1/jwks
```

She copies what is inside the `keys` array for `inline` registration and drops the surrounding `{"keys": [...]}` wrapper.

One prerequisite remains outside the cluster: her Claude Console permissions must allow creating service accounts, federation issuers and federation rules in the organization.

During setup she records each ID and uses its prefix to tell them apart:

| Format | Resource |
|---|---|
| `fdis_...` | Federation issuer, used as a rule's `issuer_id` |
| `fdrl_...` | Federation rule |
| `svac_...` | Anthropic service account |
| `wrkspc_...` | Workspace |
| UUID | Organization, for `ANTHROPIC_ORGANIZATION_ID` |